**Q: I heard there's a written guide that goes along with the "Computer and Browser Use with Claude" quickstart. True?**

True. The computer-use-best-practices quickstart in Anthropic's anthropics/claude-quickstarts repository, titled "Computer and Browser Use with Claude," pairs with a companion computer-use best-practices guide. The guide is at https://claude.com/blog/best-practices-for-computer-and-browser-use-with-claude. According to the quickstart's README, the code and the guide are intended to be read side by side. That fits the nature of the project, which is a reference implementation meant to be read, understood and modified for your own use case, so keep the guide open while you go through the repository.